"App protection status" in the Microsoft Intune admin center confirms that an app-protection policy has reached Claude for Intune, the managed Claude app for iOS and iPadOS on Enterprise plans. It sits under "Apps," then "Monitor." After creating the policy, an admin waits about 30 minutes for it to reach employees and asks a single employee to sign in before announcing the app to everyone else. Claude for Intune should then be listed for that employee with the policy applied.